# Worked example: a new system prompt mid-conversation in Ruby and PHP

A team runs two services on Claude Opus 5.6. Both use message threads, the beta Messages API feature that stores a conversation server-side for a short time.

The Ruby service (SDK 2.2.0) opens a chat with `client.beta.messages.thread(...)` and adds turns with `thread.send_message({...})`. The PHP service (SDK 1.2.0) uses `$client->beta->messages->thread(...)` and `$thread->send([...])`.

**Step 1: the refusal.** When a chat moves from sales to billing, the Ruby code tries to send a turn with a different `system`. The helper refuses it, since the thread already has a response and neither `system` nor `tools` may change after that.

**Step 2: the options.** A new thread can be started from the old thread's params, or the thread can be forked and the fork updated ahead of its first turn. Each option resends the entire conversation in a new create request.

**Step 3: the choice.** This chat contains `thinking` blocks. On Claude Opus 5.6, a changed `system` invalidates existing `thinking` and `redacted_thinking` blocks, and the create request can return a 400. Forks retain those blocks, so the team starts from the params and deletes the blocks from `messages`. The PHP service follows the same steps.

**Step 4: the related agent.** A Python job (`anthropic` 2.2.0) changes tools during a beta tool runner run, which is on a thread by default on platforms that support threads. It needs a new runner for each change, or `tool_runner(..., thread=False)` at creation; TypeScript uses `toolRunner({ ..., thread: false })`. If its conversation carries across the change on Claude Opus 5.6 or Claude Sonnet 5.6, the earlier thinking blocks must likewise be left out to avoid the 400.